**Choosing an Output Format for the `ant` CLI**

The `ant` CLI for the Claude API takes a global `--format` flag with seven values: `auto`, `json`, `jsonl`, `yaml`, `pretty`, `raw` and `explore`. The right one depends on who or what reads the result.

**A person browsing a large response.** Choose `explore`. It opens the interactive explorer, a fold-and-search text interface in which the arrow keys expand and collapse nodes, `/` starts a search and `q` quits.

```bash
ant models list --format explore
```

**A person glancing at a result.** `pretty` draws a box around the response. What it prints isn't JSON, so it doesn't belong in front of a JSON parser.

**A program that wants JSON for one resource.** Both `json` and `auto` print indented JSON.

**A script that processes a list.** Use `jsonl`. List endpoints fetch further pages automatically, and this format writes every item as a single line of JSON. Line-based tools such as `head` and `grep` therefore hand back complete items.

**A YAML parser.** With `yaml`, the items of a list or the events of a stream come out as one YAML list. The format also works for a single resource:

```bash
ant models retrieve --model-id claude-opus-5-6 --format yaml
```

**No flag at all.** The default depends on the command. Creating or modifying a resource gives `auto`. Listing or retrieving gives the explorer when output goes to a terminal and indented JSON when it goes into a pipe, so the same command looks different at a prompt than it does inside a pipeline.